**Self-test: which measurement can see a Claude API latency change?**

Each exercise describes a change to an application built on the Claude API. "The eval" is the project's set of tasks that scores answer quality. Try each exercise before reading its answer.

**1. A team adds prompt caching to a long system prompt. What is the cheapest way to see the effect on the wait?**
Time one request shape with a probe. The same route suits a shorter prompt or a per-call setting.

**2. The probe in exercise 1 shows a faster response. Is the change a win?**
Not yet. A timing carries no information about quality, so a change timed on a single request still has to meet the eval first.

**3. An agent's tools are rewritten to return larger pages of results, so Claude reads different content over the course of each task. Will a probe do?**
No. When a change alters what Claude sees or writes across a task, the whole eval is the route that can measure it.

**4. A proposal acts on the shape of traffic. Where does its effect show?**
In the logs.

**5. Someone suggests a limit on long-running work. Are new timed runs the first step?**
A count on recorded runs is the cheapest way to assess a limit.

**6. The unchanged setup is run twice on the eval and takes 20.0 and 21.5 seconds (illustrative figures). The changed setup takes 20.4. What is the finding?**
"Can't tell". The 1.5-second gap between the two unchanged runs is the noise, and the difference falls inside it. Reporting "no change" would be a different claim, and this test does not support it.